**What are all the triggers for `linked_billing_required`?**

*Building error handling and I'd like them in one place.*

The error concerns organizations that Anthropic has limited to billing customers under Linked billing, the Claude Platform OAuth beta that charges requests to a customer's Claude organization. For such an organization, the Claude API returns it in three situations:

1. A model request doesn't bill a user profile, the record that represents a customer.
2. The billed profile has `access_type` set to `application`. Only `passthrough` profiles can be billed.
3. The billed profile is linked to the organization that owns the app, and the app's status is something other than **Testing**.